# Review notes: subscription lookup in an MCP events server

These notes review a draft server that adds webhook delivery under SEP-3415, the MCP Events Extension proposal (created 2026-10-05, status Final). In that mode, clients call `events/subscribe` to register a callback URL and `events/unsubscribe` to remove it. The draft stores subscriptions under `(delivery.url, name, arguments)`, accepts anonymous calls, and plans to let clients unsubscribe by sending back the `id` from this response:

```jsonc
{
  "resultType": "complete",
  "id": "sub_a3f1c8e2b0d49f7e",
  "refreshBefore": "2026-02-19T16:30:00Z",
  "cursor": "cursor_start_001",
  "truncated": false
}
```

**Blocking: anonymous calls.** Both methods MUST be called with an authenticated principal, and a call without an authorized principal MUST be rejected with `Forbidden`. The draft's three-part tuple is guessable, so any caller could unsubscribe another tenant or rotate its secret. If this server stays unauthenticated, it may offer poll and push delivery, but not webhook.

**Blocking: incomplete key.** The subscription key is `(principal, delivery.url, name, arguments)`. The principal is the server's canonical identifier for the authenticated subject, for example an OAuth `sub`, an API key ID or a service-account name. Compare `arguments` by canonical-JSON equality. This key drives the idempotent upsert on subscribe, the lookup on unsubscribe and the isolation of tenants. Clients do not generate an `id` of their own.

**Blocking: `id` as input.** No method accepts `id`. The server derives it deterministically over the key, for instance as a truncated SHA-256 of the key's canonical serialization. It returns the value in the subscribe response and sends it in the `X-MCP-Subscription-Id` header on every delivery. It is a routing handle and not a capability, so knowing another tenant's `id` authorizes nothing.

**No change needed: logging.** The draft writes `id` to its logs, which a server MAY do.